**Write connectors without an approval gate**

The build-connector skill in Anthropic's Small Business plugin names "a write connector with no approval gate" as one of its gotchas. An approval gate is a step where the owner confirms a change before it happens. According to the skill, a connector able to modify the system of record unattended can do damage nobody notices for weeks. The bad pattern it describes is building write access because the owner asked for it and leaving the gate out.